Seven days may turn out to be too short for a customer preparing an answer. A customer who keeps Enterprise Frontier Safeguards data in their own Amazon S3 or Google Cloud Storage bucket then contacts the platform company, meaning the business that runs their linked workspace on Claude Platform. The message has to come while the seven days are still running. That window is the Safety Case's response period.